Forty minutes into a run, the developer of a grant-application assistant for small nonprofits sees the agent still working through funder guidelines and wonders how to put a ceiling on what this run can cost. For the session already underway, it is too late. Claude Managed Agents, reached through the beta `client.Beta` methods of the C# SDK, accepts a budget only when a session is created, and none can be added afterward.

The fix belongs in the code that starts runs. Passing the `Budget` property to `client.Beta.Sessions.Create` gives the next session its cap from the outset:

```csharp
using Anthropic.Models.Beta.Sessions;

var session = await client.Beta.Sessions.Create(new()
{
    Agent = agent.ID,
    EnvironmentID = environment.ID,
    Budget = new() { MaxListCost = new() { Amount = "2500", Currency = "USD" } },
});
```

`Amount` counts cents, so this example sets $25.00. Here `agent` and `environment` are objects the application created earlier.